Handwritten order slips pile up at a wholesale bakery, and an employee retypes them every evening. Before writing any integration code, the bakery's developer wants to see what Claude does with a photo of one.

Claude's vision capability, a stable feature, lets developers send images to Claude, and there are three ways in. On claude.ai, an image can be uploaded like any file or dragged and dropped straight into the chat window, which suits a first quick look. The Playground in the Claude Console accepts images added directly to any **User** message block, so the developer can try a slip alongside a draft prompt. The third route is an API request, which is what the bakery's own software would send once the experiment turns into a product. In that request, the photo travels as an `image` content block.